**Multi-minute startup hang in Claude Code on Bedrock**

A Claude Code startup that stalls for several minutes on Bedrock, on a network that restricts egress, matches a bug resolved in version 2.1.206 (July 9, 2026). Running `claude --version` shows whether an installation predates the fix. Besides Bedrock and the restricted network, the hang involved using a helper configured as `awsCredentialExport`.